**Why a bare program name fits a Mac but not Windows in Claude Desktop machine-creation commands**

A short name such as `acme-dev` is enough on macOS or Linux when the user's login shell exports a `PATH` that contains it, and an absolute path is accepted there too. Windows requires the full location from the drive letter, pointing at an `.exe`, `.cmd`, or `.bat` file. These rules govern the `command` field of `sshHostCommands`, the Claude Desktop setting that runs a tool to create a remote machine for SSH sessions. In JSON, a Windows path needs doubled backslashes or forward slashes, as in this placeholder:

```json
"command": "C:/Tools/acme-dev.cmd create"
```